**For the final turn I set `output_format`, which earlier turns don't use. Model, system and tools stay put, so caching is safe?**

Not quite, since those three aren't the only inputs that affect the prompt. For the lifetime of a cached conversation on the Claude API, also keep these constant:

- `tool_choice`
- `thinking`
- `context_management`
- `output_config`
- `output_format`
- the set of active `anthropic-beta` headers

Cache diagnostics, the feature that compares a request with the one in `diagnostics.previous_message_id`, has no dedicated `*_changed` type for them. If `model`, `system` and `tools` match but one of these differs, `cache_miss_reason.type` is `unavailable`. The request is still processed normally.